While writing typed models for a Go client, Amara hits two similarly named objects about whether people at Anthropic review a team's model traffic. She can't tell if she needs one struct or two, or whether a plain true/false field would do.

The beta Workspaces API on the Claude platform defines them separately. `BetaAnthropicHumanReview` is the Workspace's human review setting. `BetaAnthropicHumanReviewParam` sets whether Anthropic's human review applies to the Workspace's inference data. Their shape is the same: each is an object with a `type` whose value is `"disabled"` or `"enabled"`.

```json
{"type": "enabled"}
```

```json
{"type": "disabled"}
```

A boolean would not match this shape. Amara models each one as an object holding a `type` string limited to those two values, and keeps both names so that her code distinguishes the setting from the parameter.